# Troubleshooting: `BetaAutoResumeMiddleware` is installed but the answer is incomplete

**Applies to:** the Anthropic Python SDK with `BetaAutoResumeMiddleware`, which sends another request to continue a turn whenever a response stops at `max_tokens`, the server timeout or `pause_turn`.

**The reply stopped early and was not continued.** Check the request's parameters first. A small `max_tokens`, `stop_sequences`, an output format or a strict tool makes most requests impossible for the Claude API to resume.

**The middleware seems to be skipped altogether.** Three kinds of request fall outside it: those that set `thread` themselves, `count_tokens()` calls, and batches. Where one of them needs the `resumption-2026-10-08` beta, list that beta in `betas` yourself.

**The last block is missing from `content`.** A block that was cut off, in a turn that was not resumed, is placed in `incomplete_content`. Look for it there.

**`parsed_output` is `None`.** With `parse()` or `stream()`, that is the value for an answer that remains cut off. The exception is an answer in which a complete text block came earlier.

**The call ran longer than `timeout`, or returned more than `max_tokens`.** Both settings are applied request by request. A turn that is resumed consists of several requests, and neither value limits their sum.

**The call raised an error after the first response had arrived.** A request that resumes the turn can fail like any other, and when it does the call raises the error from that request.